A tutoring startup runs hour-long math chats on Claude Opus 5.6, and its finance lead asks whether a smaller model could write the recaps of old turns to save money. The app uses threshold compaction, the beta Claude API feature that summarizes older context automatically once input tokens reach a set trigger.

Threshold compaction has no setting for that. Whichever model the request names also writes the summary, and a different or cheaper summarizer cannot be selected. In this Python SDK call, `claude-opus-5-6` produces both the answer and any summary:

```python
import anthropic

client = anthropic.Anthropic()
messages = [{"role": "user", "content": "Help me with fractions"}]
response = client.beta.messages.create(
    betas=["compact-2026-01-12"],
    model="claude-opus-5-6",
    max_tokens=16000,
    messages=messages,
    context_management={"edits": [{"type": "compact_20260112"}]},
)
```

The team should plan its costs on the basis that Opus 5.6 does the summarizing.